**How the Zoom plugin bridges Campaign SDK web content to native iOS code**

The Zoom plugin is a partner-built Claude plugin for planning, building and debugging Zoom integrations, kept in Anthropic's knowledge-work-plugins GitHub repository. Its virtual-agent skill includes an iOS example file named `js-bridge-patterns.md`. A JavaScript bridge here means JavaScript, held in Swift strings for injection, that passes events from the Zoom Campaign SDK web content to native iOS code. Each message travels through an entry under `window.webkit.messageHandlers`.

The first snippet is stored in a Swift constant called `exitHandlerScript`:

```swift
let exitHandlerScript = """
window.addEventListener('zoomCampaignSdk:ready', () => {
  if (window.zoomCampaignSdk) {
    window.zoomCampaignSdk.native = {
      exitHandler: { handle: function() { window.webkit.messageHandlers.zoomLiveSDKMessageHandler.postMessage('close_web_vc'); } },
      commonHandler: { handle: function(e) { window.webkit.messageHandlers.commonMessageHandler.postMessage(JSON.stringify(e)); } }
    };
  }
});
"""
```

Two conditions come before any assignment. The `zoomCampaignSdk:ready` event has to fire on `window`, and `window.zoomCampaignSdk` has to exist when it does. With both met, the script sets `window.zoomCampaignSdk.native` to an object with two members, `exitHandler` and `commonHandler`, and each member exposes a function named `handle`.

The members differ in what they send and where. The `handle` function of `exitHandler` takes no argument and posts the fixed string `'close_web_vc'` to `zoomLiveSDKMessageHandler`. In `commonHandler`, `handle` accepts an event `e`, converts it with `JSON.stringify(e)`, and posts the resulting JSON string to `commonMessageHandler`. Native code therefore gets a plain literal on one handler and a serialized event on the other.